**An agent loop that regenerates tool descriptions each turn**

Imagine an agent on Claude Sonnet 5.6 that rebuilds its tool descriptions with fresh wording before each request. Once the wording differs, the prompt cache starts over and earlier thinking blocks are no longer valid, so passing them back yields a 400. No account is exempt on that model, nor on Claude Opus 5.6, Claude Fable 5.2 or Claude Mythos 5.2, and other models that run the check may behave likewise. The cause is a mid-conversation edit to an entry in the Messages API's `tools[]` array.